**Claude Fable 5.2, Claude Opus 5.5 and Claude Opus 5 in fast mode**

Claude Fable 5.2, Claude Opus 5.5, and Claude Opus 5 are the models for which a self-hosted Claude Managed Agents server accepts fast mode by default. That default holds with the `anthropic` provider and with a model gateway using the `anthropic-messages` format. Two other models are special cases. Claude Opus 4.6 takes the setting yet runs at standard speed, and Claude Opus 4.8 is refused, which mirrors the Claude API. Agents request fast mode by setting `speed` to `"fast"`.